**`is_coordinated` on Compliance API projects**

`is_coordinated` reports which kind of claude.ai project a Compliance API record describes for a Claude Enterprise organization. It is `true` for a project in the new projects experience (one ongoing conversation that Claude coordinates) and `false` for a classic project (a bundle of chats). IDs differ too, with `chan_` starting new-experience IDs in place of `claude_proj_`. Project IDs should be treated as opaque strings, though, so read `is_coordinated` and leave the prefix unparsed.